# Timeline: one daily cycle of the dataroom-watcher agent on a closing checklist

In Anthropic's claude-for-legal corporate-legal plugin, the dataroom-watcher agent integrates with the closing-checklist skill, which tracks what a deal still needs before it can close. A daily cycle runs through these stages.

**1. The check.** Once a day, the agent looks at the checklist.

**2. Gathering updates.** If email or Slack is connected, the agent pulls any status updates from there.

**3. Recording a change.** An update goes through Mode 3, the skill's status-update mode, which accepts input from either the agent or a user. The matching item is located, and its status and the last-updated date are changed. A person making such a change by hand would type the command, the item ID and the new status:

```
/corporate-legal:closing-checklist
CP-002: Acme responded, consent form attached, needs countersignature
```

**4. Ranking by risk.** For each blocking item, the skill instructs Claude to estimate how long completion will take. Where `(due date - today) < estimated time`, the item counts as at risk, and such items are placed at the top of every status report.

**5. Posting the report.** The agent's output is Mode 4, the "what's blocking" report, which it posts to the deal team channel.

**6. What readers see first.** Above the status content sit a work-product header that varies with the user's role and a privilege notice. The notice explains that the report is drawn from the purchase agreement, diligence findings and internal deal records, and carries their privilege and confidentiality status. It warns that circulation outside the privilege circle, naming the counterparty and broader business teams, can waive privilege, and it says to confirm the distribution list before sending.